**What the tools do and what people keep: Claude products at the MVP stage**

Anthropic's "The Founder's Playbook: Building an AI-Native Startup" assigns jobs to several Claude products during the minimum viable product (MVP) stage. For each one it also reserves work for a person.

| Tool | Job in the Playbook | What stays with people |
|---|---|---|
| Claude Code | Builds from a session template holding the CLAUDE.md architectural context document, the session's task, and constraints or patterns to observe | Revisiting the scope document at the start, and logging what was built, decided and assumed at the end |
| Claude as security reviewer | Gives AI-generated code a first pass that catches a meaningful fraction of common vulnerabilities | Keeping security tooling in place, plus a human reviewer at higher stakes |
| Claude Code Security | Scans a codebase for vulnerabilities and suggests targeted patches | Reviewing those patches |
| Claude Cowork | Maintains user contact lists, runs outreach sequences, schedules feedback sessions, triages bug reports and tracks iteration cycles | Reading the weekly synthesis before asking Claude for overlooked points |

The guide attaches notes to three of these rows. It presents the closing log entry as five minutes of cheap insurance against compounding architectural drift. It credits Claude Code Security with surfacing issues that traditional methods often miss, while cautioning that the product was in limited beta at publication and that founders should confirm availability before relying on it. Cowork works with the same MCP integrations used for discovery logistics in the Idea stage.

Interpreting feedback is the job that the Playbook gives to no tool. A human stays in the collection loop to judge whether a request is a core need or a nice-to-have, whether it belongs to one customer or represents a segment, and whether the real trouble sits upstream in onboarding.